**Q: Easy first project to win over Claude Cowork skeptics?**

Jon Blackwell, Manager of Business Systems at HubSpot, recommended starting with a Mission Control Dashboard, a single place that gathers context from a team's connected tools. It depends on setup coming first: once connections such as Google Drive, Asana, Slack and calendar are configured, Claude can pull context from all of them into one place. Blackwell called the dashboard a low-effort, high-visibility win that makes the power of connected context tangible. In Blackwell's words, it "tends to be the moment teams go from curious to convinced." The suggestion was part of Blackwell's advice to teams getting started with Claude Cowork.